An automation engineer at a newspaper scripts the registration and removal of buckets with the Claude API. Requests are sometimes refused, and he wants the script to tell the refusals apart by something more exact than message text.

The Claude API's External Storage beta, which covers buckets in an organization's own cloud account, defines error details objects that each carry an `error_code`. The codes include `external_storage_in_use`, `external_storage_in_workspace_policy`, `external_storage_not_available`, `grant_required`, `invalid_storage_arn`, `provider_not_allowed`, `storage_already_registered`, `storage_attach_limit_reached` and `storage_capacity_reached`.

Each code belongs to its own object. `BetaGrantRequiredErrorDetails` has `error_code: "grant_required"`, for example, and `BetaInvalidStorageARNErrorDetails` has `error_code: "invalid_storage_arn"`. His script reads `error_code` from the details and picks a handler for each value.